When the wait before Claude's first output token needs to be shorter, one approach is to avoid processing the same opening stretch of the prompt again on each request. Prompt caching on the Claude API does this. Any call that reads a cached prefix bypasses the work of reprocessing it, which lowers that call's time to first token, usually abbreviated TTFT.